**What exactly is Claude for Education, and is it the same at every school?**

Claude for Education is Claude used through an account that your university sponsors. It isn't guaranteed to look identical everywhere, because each university can customize certain features or apply policies of its own. If a friend at another school describes something that doesn't match what you see, local customization may be the reason. For the rules and settings that apply at your institution, ask your university's IT department, which can give you the institution-specific guidelines.